**Q: I'd like to try making my first Agent Skill this weekend, but I don't know where to begin. What are the basic steps?**

Anthropic's recipe starts with a file named SKILL.md. Write it with a name, a description of what the skill does and when to use it, and step-by-step instructions. The name and description go in YAML frontmatter at the top, as in Anthropic's minimal example:

```yaml
---
name: brand-style-guidelines
description: Anthropic's official brand colors and typography…
---
```

Next, add any scripts or reference files that the instructions point to. Finally, install the folder where your agent can find it. In Claude Code, that is `~/.claude/skills/` for personal skills or `.claude/skills/` for project skills.